A game studio keeps its playtest-feedback agent and its environment in files, but a designer sometimes changes the live resources by another route. The lead developer is considering a script to notice when files and live state drift apart.

`ant apply` (`ant` CLI 1.30.0 or later) already records what it needs for this in `claude-lock.json`, its lockfile. It checks two directions:

- **An edited file.** The `hash` field is a fingerprint of what `ant apply` last sent, so a later run can tell that the file has changed.
- **An edit made outside the files.** For an agent or a skill, the command compares the version recorded in the lockfile with the current version. For every other kind of Claude API resource, it compares the `updated_at` timestamp kept in `stamp`.

The studio's agent is therefore checked by version, and its environment by timestamp.